**Q: How do I get Claude Opus 5.5 to make decks and docs that look and read like ours? And will it nail it on the first try?**

Anthropic suggests two routes for giving Claude Opus 5.5 your house style. You can paste your brand or writing guidelines into the request. You can also point Claude to your best existing decks and ask it to match them. Those decks might sit in a Google Drive folder that Claude reaches through a connector, which is how Claude gets access to work files and systems. On Team and Enterprise plans, an owner must turn a connector on before members can use it. As for the first try, Anthropic's November 12, 2026 advice is to expect a few rounds before the result is exactly right.